`RequestOptions::with(extraHeaders: ['my-header' => 'value'])` attaches a header to a request in the Anthropic PHP SDK. If the name matches an existing header, the extra value replaces it, even when the SDK sets that header by default. Some headers are exceptions. `Authorization` is one example: the SDK sets it itself when the client's token comes from a CLI sign-in or Workload Identity Federation.

```php
$message = $client->messages->create(
    maxTokens: 1024,
    messages: [['role' => 'user', 'content' => 'Hello, Claude']],
    model: 'claude-opus-5-6',
    requestOptions: RequestOptions::with(extraHeaders: ['my-header' => 'value']),
);
```